`GOOGLE_APPLICATION_CREDENTIALS` names a key file, one of several ways to supply Application Default Credentials to the beta SDK clients for Claude Models on Google Cloud (Anthropic managed). The clients draw their Google access token from those credentials. During local development, the command below provides them. A workload running on Google Cloud uses its attached service account. Google's Workload Identity Federation and service account impersonation are supported through the same mechanism.

```bash
gcloud auth application-default login
```